**No sign of malice is not proof of safety**

When the scanning model finds nothing that suggests a user's skill or plugin is malicious, Claude Desktop on third-party (3P) can give it the result **Pass**. That label reports only an absence of warning signs and makes no promise of safety. A program that processes one of the files may interpret it in another way than the model did, so administrators shouldn't treat a passing skill scanning result as certification of the skill or plugin.